Ramp, listed in the Claude marketplace for analyzing spend and handling expenses, bills and approvals, has five named tools that do not use the `load_` prefix found on the rest of its tool list. They are `execute_query`, `clear_table`, `get_ramp_categories`, `submit_feedback` and `get_current_user`. Together with the twelve `load_` tools, these five bring the total to 17.